Tracing where a hardcoded number in a valuation workbook came from depends on a note attached to its cell. For Discounted Cash Flow models, Claude is to write that comment as the value goes in, following the pattern "Source: [System/Document], [Date], [Reference], [URL if applicable]". No new section begins until each blue input carries one, and a stand-in such as "TODO: add source" or a plan to add comments at the end is prohibited. This practice is laid down by the dcf-model skill in Anthropic's financial-services repository.